**Q: Where does `ant apply` get its definitions in the docker-memory quickstart, and will it create things without asking me?**

In Anthropic's claude-quickstarts docker-memory demo, `ant apply` reads one file per resource:

- The agent comes from `agents/memory-demo.md`. Its frontmatter is the configuration and its prose is the system prompt.
- The self-hosted environment comes from `environments/self-hosted.yaml`.
- The memory store comes from `memory_stores/user-preferences.yaml`.

The command waits for you before creating anything. It shows the plan first and creates all three resources once you approve it.